**Create the helpers first, then the agent that calls them**

Order matters when you assemble a team in Claude Managed Agents (beta): a lead refers to its subagents by ID, and an ID exists only after that agent has been created. With a reviewer and a test writer already saved as `reviewer_agent` and `test_writer_agent`, the last step in the Python SDK is a call to `client.beta.agents.create`:

```python
lead_agent = client.beta.agents.create(
    name="Engineering Lead",
    model="claude-opus-5-6",
    system="You coordinate engineering work. Delegate code review to the reviewer agent and test writing to the test agent.",
    tools=[{"type": "agent_toolset_20260401"}],
    multiagent={
        "type": "multiagent_20261001",
        "subagents": {
            "type": "enabled",
            "predefined_agents": [
                {"type": "agent", "id": reviewer_agent.id},
                {"type": "agent", "id": test_writer_agent.id},
            ],
        },
    },
)
```

The `multiagent_20261001` type shown is not available on Amazon Bedrock.